By default, Google OAuth sign-in in Claude Desktop on 3P uses the claude.api scope, and on Vertex AI it uses cloud-platform instead. An administrator who needs a different set writes the scopes as one space-separated string. That string goes in `inferenceVertexOAuthScopes`, the "Google OAuth scopes" key that the app has supported since version 1.2581.0.